**How do I get old dreams out of my list in the Claude API?**

*My dreams list is full of finished jobs. Is there a way to tidy it up? And can I bring one back if I change my mind?*

Archive them. In the Claude API's Dreams API (research preview), `POST /v1/dreams/{dream_id}/archive` hides a dream from the default list of dreams. A dream is an asynchronous job that reorganizes a memory store, and it can be archived once its status is `completed`, `failed`, or `canceled`.

On your second question: no, archiving is permanent and can't be undone. You can still fetch the dream by its ID afterward, but you can't return it to its unarchived state, so check that you have the right ID before calling the endpoint.